Priya maintains a Django service, and her project's CLAUDE.md has grown to 600 lines. Most of it is a pull request review checklist and a database migration procedure. She pays for those tokens even when she only asks Claude Code to fix a CSS bug.

Claude Code loads CLAUDE.md into context at session start, so every workflow written there is present during unrelated work. Skills behave differently: a skill loads on demand, only when it is invoked. Priya should move the review checklist into one skill and the migration procedure into another, leaving only essentials in CLAUDE.md. Her base context gets smaller, and token costs in Claude Code scale with context size. The recommended target is to keep CLAUDE.md under 200 lines.